Cross-posting copies some events from a dynamic workflow run's threads onto the primary thread of a Claude Managed Agents (beta) session. The copied events are the lifecycle ones: `session.thread_created` and the `session.thread_status_*` family. Message events from run threads are excluded. Thread webhooks also fire for run threads, exactly as they do for other child threads. Since the primary thread's own status events sit next to the cross-posted ones, a client reads `session_thread_id` on each to learn which thread it describes.